**Q: Quick way to tell, from inside a Claude Code session, whether the org's settings from claude.ai apply to me?**

Run `/status` and read the `Setting sources` line. When server-managed settings apply, that line lists `Enterprise managed settings` with `remote` in parentheses.

Server-managed settings are the configuration that an Owner or Primary Owner defines under **Organization settings > Claude Code > Managed settings** on claude.ai, on a Claude for Teams or Claude for Enterprise plan. Claude Code fetches them from Anthropic's servers at startup and refreshes them hourly during the session. The word `remote` next to the `Enterprise managed settings` entry is the marker to look for.